`io.Reader` is the type that the Anthropic Go SDK gives to request parameters for file uploads in multipart requests to the Claude API. The SDK reads the contents and sends them as a multipart form part. That part's content type is `application/octet-stream` by default. The exception is a reader that has a `ContentType()` method, which supplies the content type in place of the default.